A moving company's engineer reads a fingerprint aloud from a deployment that has carried Claude's requests to the dispatch server for months. The administrator scrolls through the admin page and can't find a match. They wonder whether to write the value down and move on.

The Claude Enterprise MCP tunnel check treats this mismatch as a signal. When an install that has ever connected to the tunnel prints a certificate authority (CA) fingerprint that an Owner doesn't find under **Certificates**, or prints nothing at all, its proxy can be using an old CA that the command doesn't print. The engineer looks up the old fingerprint in the company's records and adds it to the list of expected CAs.

That addition matters for the Owner's later comparison, because revoking a CA that an install still uses makes its requests fail immediately.